Over one semester, a department chair named Walter asked Claude for several recurring posts: morning meeting notes, a Monday risk list and a Friday summary. Now the term is over. He can't recall everything he set up, and he wants less of it.

These recurring posts are routines in his direct message (DM) with Claude Tag, and he manages them by writing in that DM. When he asks, "What routines do I have here?", Claude lists the ones he set up in the DM. To change one, he describes the change, for example, "Leave committee meetings out of the morning prep notes." To stop one, he names it: "Stop the Friday recap."

The morning prep notes keep posting until Walter changes or stops that routine, so the end of term alone won't end them.